**Pull request description: add a meeting-room tool to our Claude Managed Agents scheduling agent**

**Summary.** This change adds a custom tool (one that our application executes) and puts it under the `auto` permission policy. The Python SDK's session tool runner serves our tools.

**Commit 1: move to the latest SDK.** This commit has to land first. An older SDK's session tool runner or environment worker can execute every call, including a denied one, which makes `auto` and `always_ask` unsafe on tools that it serves. The latest release holds an `ask` until our code sends `user.tool_confirmation`, and it supplies the types for the new fields.

**Commit 2: define the tool.** Because `auto` depends on the name and the description, the description spells out what changes.

```json
{
  "type": "custom",
  "name": "hold_room",
  "description": "Place a hold on a meeting room, making it unavailable to others until the hold is released.",
  "input_schema": {
    "type": "object",
    "properties": { "room": { "type": "string" } },
    "required": ["room"]
  },
  "permission_policy": { "type": "auto" }
}
```

**Commit 3: resend existing policies.** An agent update overwrites the entire `tools` list. Our `cancel_meeting` tool is `always_ask`, so the update repeats that policy. Sent without `permission_policy`, it would silently revert to the default, `always_allow`.

**Commit 4: narrow the change detection.** The sync job used to compare the full agent read with our configuration. A read can include fields and defaults that we never sent, so the job now looks only at the fields that we set when it decides whether the agent needs an update.